Sandbox hardening is left to you in self-hosted Claude Managed Agents (beta), because Anthropic neither inspects nor verifies the sandbox image. Tools run with whatever permissions your process has, so the process configuration sets their limits. Apply least privilege to the process user and run as a non-root user. Drop the Linux capabilities that aren't necessary, and use a read-only root filesystem.